`max_tokens`, `stop_sequences`, `stream`, `metadata` and `service_tier` make up the named free fields of a Claude API message thread (beta), meaning each turn can use a different value. Other fields that the message threads documentation doesn't name are free as well. This sets them apart from create-only fields (`system` and `tools`), which are sent once, and from fixed fields such as `model`, which must match the create request on every turn.